Signature freshness, signature role, and the meeting identifier and passcode mapping are things to check when a macOS app built on the Zoom Meeting SDK hits an error while joining or starting a meeting. The Zoom plugin, a Claude plugin in the `partner-built/zoom-plugin` directory of anthropics/knowledge-work-plugins, lists these checks in its macOS troubleshooting guide under the heading "Join/start flow errors".